# Worked Example: Selecting a Participant by Clicking Their Video in Zoom Custom UI Mode

A developer is building a Windows meeting app with the Zoom Meeting SDK in Custom UI mode, where the app provides its own window and the SDK renders video inside it. The goal is to let users click a participant's video to select that person.

**First attempt.** The developer handles `WM_LBUTTONDOWN` in the parent window's WndProc, the procedure that receives the window's messages. Clicks on the video area never reach it.

**The cause.** The Zoom plugin for Claude explains that Custom UI mode is not "HWND hijacking". The SDK leaves the app's window and WndProc alone and instead renders into child windows it creates inside the parent, using its own D3D pipeline. That child HWND has its own WndProc, which intercepts input. Mouse and keyboard events landing on video therefore bypass the parent.

**The fix.** Click handling moves into the `onWindowMsgNotification` callback. The SDK forwards these messages back to the app through callbacks:

```
WM_MOUSEMOVE, WM_MOUSEENTER, WM_MOUSELEAVE,
WM_LBUTTONDOWN, WM_LBUTTONUP, WM_RBUTTONUP,
WM_LBUTTONDBLCLK, WM_KEYDOWN
```

Since `WM_LBUTTONDOWN` is on the list, the selection logic can respond to it there.

**What the participant tiles are.** The developer also learns that the tiles have no windows of their own. Video elements, whether Active or Normal, are logical render regions on one D3D surface. The app positions each with `SetPos(RECT)`, which tells the SDK's compositor where to put that video texture in the container:

```cpp
pActive->SetPos(rect);
```

Here `pActive` is an active-speaker element and `rect` is the region it should occupy.